**Sampling loop for the browser toolset**

The sampling loop is the outer code that calls the Claude Messages API repeatedly and feeds tool results back. For the browser use tool it is the standard agent loop, with `{"type": "browser_toolset_20260801"}` in `tools`. The Python filter below skips anything that isn't a browser call, which is fine only when no other tool is declared. With additional tools, send their blocks to their own handlers at this point.

```python
if block.type != "tool_use" or block.toolset_name != "browser":
    continue
```